**An app tool call that never arrives at the MCP App**

Suppose a user asks Claude to add milk to a shopping list MCP App, but the app's `add_item` tool never runs and Claude gets back an error result. One explanation is the state of the page in front of the user. Claude's call to an app tool, meaning a tool registered in the app's rendered UI (its view), goes out only while that view is loaded in the user's open Claude page. Otherwise the call stays unsent, and the error result tells Claude so.